An accounting tool uses Claude to pull the total from scanned invoices. For testing, the developer already has the correct total for every sample invoice, yet he drafts a prompt asking another model whether each extracted amount "looks right."

A model is unnecessary for this grade. When grading eval outputs for a Claude application, a programmatic check (ordinary code that decides pass or fail) is preferable to an LLM grader wherever such a check exists. An LLM grader, a model that judges outputs, can be gamed and can fixate on surface features. Here a Python comparison is enough:

```python
def grade(extracted_total, expected_total):
    return extracted_total == expected_total
```

If the tool also wrote a free-text expense summary with no programmatic check available, an LLM grader could cover that part, with graded examples reviewed by a person before the rubric is fixed.